**A field you didn't send appears in the toolset response**

A Claude Managed Agents (beta) toolset entry sent as `{ "name": "web_search", "enabled": false }` comes back in the response with one field you didn't supply. The server works out that value from the entry's `name`, so supplying it is unnecessary, yet responses always carry it. The field is `type`, the discriminator that the Claude SDKs use for per-tool `configs` entries. SDK typing has no effect on the JSON an entry serializes to, and requests whose entries contain just `name`, `enabled`, and `permission_policy` are accepted either way.